**Q: People keep telling me keys are the old way. Is there anything a Claude Developer API key is still the right answer for?**

Two situations call for it. One is a server with no identity provider to issue it signed tokens. The other is any tool that asks you for a key: the Developer API key is the Claude API credential to give it.

Reach is the other difference. A Developer API key can reach a single workspace or several, whereas CLI sign-in, Workload Identity Federation, and App Attest each give a token for one workspace. When you go looking, note that the Claude Console simply calls it an "API key" and lists these keys on its **API keys** page.